The Concentriq LS plugin in the Claude marketplace provides Claude with four embeddings tools. The plugin connects Claude to Concentriq LS for work on pathology images, and its listing includes these names among its tools:

```
estimate_embeddings_job
get_embeddings_job_status
get_image_embedding_details
list_embeddings_models
```

Two of the names refer to an embeddings job, one to image embedding details, and one to embeddings models.